Two teammates at a small consultancy want to review what their agent's memory cleanup produced, but their questions differ. One asks what a single run changed. The other has tried several runs and wants to weigh the results against each other.

Both are asking about dreams in Claude Managed Agents, batch jobs that read transcripts and an existing memory store and write a new store. Anthropic's "Agents that remember" workshop from Code with Claude 2026 shows a Console view for each question. The link in the dream detail displays the changes that the dream made, as a snapshotted comparison, which serves the first teammate. The **Memory Stores** page allows different output stores to be compared against one another, as a live comparison, which serves the second.